# A model decision, step by step: why WRTN chose Claude

WRTN is a small entertainment company in the Asia Pacific region, as Anthropic's case study classifies it. It works as a consumer AI aggregator in South Korea and Japan and uses the Claude Platform for character interactions and creative storytelling that reach millions of users across Asia. The judgments below are WRTN's own, and the case study names no Claude model version.

**The need.** Djay Lee, CPO and co-founder, said that people who live in cities want meaningful connections with friends, family and loved ones, often cannot have them, and feel very lonely. WRTN answers that need in Korea with interactive stories and AI companionship.

**The requirements.** WRTN's companions must carry on meaningful dialogue and keep appropriate boundaries. They differ from story characters, which fill specific storytelling roles, because their purpose is what Lee called "a new form of socialization between a human and an AI."

**The check.** To ensure that companion interactions feel natural, meaningful and safe, the company tests different models.

**The reasons for the choice.** WRTN gave two:

1. Natural engagement with users, particularly in Korean. "Claude has a more natural Korean tone and emulates human language better, understands intent, and knows how to speak sentimentally," Lee said.
2. Prompt adherence. WRTN found that Claude followed prompts more strictly than other models did, a trait that suits character-based interactions.